**I run a small online store and a friend mentioned Anthropic's commerce agents blueprint. I assumed it's only about bots that help shoppers buy things. Is that right?**

Only half of it is about that. Anthropic's commerce agents blueprint, announced on Sep 2, 2026, covers two kinds of agent, and they differ in whom they represent. The first is a shopping agent, which acts for the customer. The second is a merchant agent, which acts for the store. As a store owner, you have a working reference for both sides: an agent built with Claude that serves your shoppers, and one that works on behalf of your business.